**Q: Listing memories with `depth=2` gives me a 400. I just wanted two levels of folders. What's wrong?**

Only `0` and `1` are valid. On the list endpoint for Claude Managed Agents memory stores (beta), `depth` controls how far the results go below `path_prefix`, the directory being listed. Omit it or pass `0` to get the whole subtree. Pass `1` to get only the immediate children. Any other value, including `2`, returns a `400` error. This Python SDK call lists the top level of a store:

```python
page = client.beta.memory_stores.memories.list(
    store.id,
    path_prefix="/",
    depth=1,
)
```

For two levels, list the full subtree and filter on each item's `path` in your own code.